**Q: For Zoom Phone outbound calling, I believe one read scope handles both the countries list and the exception rules at a given level. Is that correct, and does updating work the same way?**

Correct on both counts, at every level (account, site, user and common area). The Zoom plugin for Claude's granular OAuth scopes reference, in anthropics/knowledge-work-plugins, assigns one read scope to both getting the outbound calling countries and regions and listing the exception rules. Likewise, one update scope covers updating the countries or regions and updating an exception rule. The write scope adds an exception rule, and the delete scope deletes one.

At user level, for example, `phone:update:user_outbound_calling_rule:admin` is listed for both "Update user level outbound calling countries or regions" and "Update user level outbound calling exception rule".